**I've written plenty of error strings for human developers, but what should an MCP tool's error message contain when Claude is the one reading it?**

Two things, every time: what went wrong and what to do next. Claude can't see the code your MCP tool runs, so the error message is its only clue about the failure.

Take a meeting-room server with two tools, `book_room` and `find_available_rooms`. If Claude passes the number on the door instead of the room's ID, a bare "Error executing tool book_room" leaves it guessing between a wrong ID, a room that's already booked and an API outage. A message with both parts removes the guesswork:

- What went wrong: "No room has the ID 612."
- What to do next: "Call find_available_rooms to look up the room's ID."